Connectors, in the Claude Office add-ins (Excel, PowerPoint, Word, Outlook) on a third-party platform such as Amazon Bedrock, Vertex AI, Microsoft Foundry or an LLM gateway, are remote MCP servers. An admin lists them in the `mcp_servers` configuration key or in the Enterprise Admin Console. The add-in calls each server directly from the user's machine, with no Anthropic service in between, so the server has to accept requests from a browser.